The organizer of a coding competition stores the answer files in a workspace called "Judging" and lets contestants' practice bots use one called "Arena". Both sit in a single Google Cloud project on Claude Models on Google Cloud (Anthropic managed), and she assumes the bots can't reach the answers.

The workspace split doesn't give her that. Workspaces within one project keep resources apart, but they don't limit who can read, use or manage those resources. IAM (identity and access management) roles are granted on the Google Cloud project, so the role that lets the bots call the API applies to "Judging" as well as "Arena".

Resources that certain people or services must not reach belong in a separate project, so the answer files move to a new one. Each project has its own Anthropic organization, which means repeating the account setup there from step 2 (enabling the services).